**The key moved during the check**

Two colleagues at a fintech startup are working on the same afternoon. Lena runs the call that creates a Workspace encrypted with the company's key, while Omar is making changes to that key's setup. Lena's call fails with HTTP 409, and she wonders whether she has to rebuild the request.

She doesn't. On the Claude API, Create Workspace (`POST /v1/organizations/workspaces`) returns `external_key_changed` with status 409 when the external key changed while the request was validating it. The external key is the customer-managed encryption key (CMEK) configuration named in the `external_key_id` body parameter, and the code appears in `error.details.error_code` of the response body.

The fix is to send the request again. Lena confirms the code and reruns the same call.